**Q: We sync customers from our own database and don't store Salesforce IDs. Can I address records by our own key, and how do I tell whether a write created or updated something?**

Yes. The Salesforce REST API can address a record by external ID, meaning a field on the object plus its value, at `/sobjects/{type}/{extField}/{extValue}`. According to the salesforce-api skill in Anthropic's claude-tag-plugins repository, `GET` on that path reads the record, `DELETE` removes it and `PATCH` upserts it.

An upsert returns `201` when it created a record and `200` when it updated one, and the response body includes `"created"`. If the external ID isn't unique, the response is `300` along with the matching records. When the call must never create a record, add `?updateOnly=true`:

```
PATCH /sobjects/{type}/{extField}/{extValue}?updateOnly=true
```